**The `cert-renew` egress rule and follow-up after a manual renewal**

`cert-renew` is the egress policy rule to check on Helm when the daily server certificate renewal of a Claude Enterprise MCP tunnel has stopped working. Read the logs of the CronJob's failed Jobs as well. On Docker Compose, the corresponding check is the renewal schedule. These checks come after the manually renewed certificate is put in use: on Helm, delete each pod still in `Init` so it restarts, and on Docker Compose, copy the new certificate to any added hosts.